**Q: We've been pasting contracts into Claude with a plain "review this" prompt. Would telling it to act as a lawyer change anything, or is that just decoration?**

Assigning a role can change the result. The evaluation in the Claude Cookbook guide on retrieval augmented generation, published July 2, 2024, in the Claude 3 era, stated that using XML tags to give Claude a specific role context, such as General Counsel, helps it catch critical legal issues and risks in a contract that it might otherwise miss. XML tags are angle-bracket markers that set off parts of a prompt, and this technique is known as role prompting. The role supplies context that leads to better identification of the legal issues that could expose a company to significant risk.